To keep long chats short, a home-renovation planner app deletes the oldest turns. A slow cost estimate that Claude requested early on finally completes, and sending it back fails.

The estimate is a late result, a follow-up to an async tool call on the Claude Messages API, and it needs its call in `messages`. Trimming the history can remove that call, and so can dropping the messages before a `compaction` block. The API then returns the 400 error ``unexpected `tool_use_id` found in `tool_result` blocks``.

If the app stores its own copy of the conversation, the developer puts the missing messages back, including both the call and its results. Without a copy, every result of that call has to be dropped. Claude doesn't receive dropped output, so the estimate would have to come from a later tool call.